**Reading a Workspace's geo settings in Terraform**

Three geographic settings describe an Anthropic Workspace's data residency: which inference geos it permits, which geo applies when a request names none, and which region stores its data. Terraform users of the public-beta `anthropics/anthropic` provider can read all three in one place. They appear as `allowed_inference_geos` (List of String), `default_inference_geo` (String) and `workspace_geo` (String), grouped in the read-only `data_residency` block of the `anthropic_beta_workspace` data source.

```hcl
data "anthropic_beta_workspace" "ws" {
  workspace_id = var.workspace_id
}

locals {
  allowed = data.anthropic_beta_workspace.ws.data_residency.allowed_inference_geos
  default = data.anthropic_beta_workspace.ws.data_residency.default_inference_geo
  storage = data.anthropic_beta_workspace.ws.data_residency.workspace_geo
}
```